The Custom role setting in Claude Enterprise is what makes a custom role's capabilities, model access, connector permissions and admin permissions apply to a member. It is set either by hand or through the identity provider (IdP) role mapping. Members left on a built-in role aren't governed by those settings, and they keep every surface, model and connector that is enabled organization-wide.